Claude Tag is an Anthropic product that brings Claude into chat tools such as Slack. A user tags @Claude in a thread the same way they would tag a colleague. Claude then picks up the context of that conversation, completes the task it was asked to do, and posts the answer or results back in the thread. Anthropic described the product this way in an article dated August 28, 2026.